# Questions developers ask first about Claude API compaction

**Who writes the summary?**
Claude does, on the server. Compaction in the Claude API takes the older turns of a conversation and puts a summary in their place, so an application doesn't need summarization code of its own.

**Is there one compaction feature or several?**
The API has two server-side kinds: compaction on demand and compaction at a token threshold. Both are in beta. They don't share a beta header; each kind has its own.

**Which kind should a new project reach for?**
Anthropic's recommendation is on-demand compaction wherever it is available, and it covers more of the common use cases. Check that your platform supports it before designing around it.

**How is compaction on demand switched on?**
Send the beta header `compact-2026-09-04` and use the `compaction` parameter, which sits at the top level of the request.

**Does compaction on demand work with message threads?**
No. It is not available with threads, so an application built on message threads can't use it. Anthropic covers threads under compaction at a token threshold.

**My history is mostly stale tool output. Do I need a summary of it?**
Not if you only want it gone. Context editing is the Claude API feature that clears old tool results or old thinking blocks by rule, without summarizing them. Compaction is the feature for cases where the older material should survive in condensed form.